Jonas, a solo developer building an internal tool, deployed the Vercel self-hosted sandbox demo from Anthropic's claude-quickstarts repository. His test session stops immediately, and the function's log says `REFUSED`.

The work item arrived without a per-session secret. Normally the Vercel Function hands the Sandbox only that secret, whose token is scoped to one session, and keeps the environment key to itself. Some environments do not issue per-session secrets, so when an item has none, the function force-stops it and logs `REFUSED`.

There is an override. Setting `ALLOW_ENVIRONMENT_KEY_IN_SANDBOX=true` with `vercel env add` makes the function run such items anyway, with the environment key placed inside the Sandbox. The agent there runs arbitrary bash and can read anything the Sandbox holds, including that key. Jonas should set this only when every session in the environment trusts every other.